**Condensing and reformatting a discovery analysis with Claude**

Claude can condense a discovery analysis and convert it into other formats, such as a one-page executive summary or a memo. A follow-up prompt might ask for a one-page memo for a managing partner that focuses on the three biggest problems with the opposing case, the strongest evidence and recommended next steps, written to be scannable so the reader grasps the situation quickly.